**Q: I thought reading flagged messages was available automatically once we had Safety Cases API access. Every read is a 404, though.**

Message reads, meaning requests to read a flagged message, have organization-level conditions of their own. Anthropic has to have turned them on for your organization, and the organization has to keep Anthropic's approval to turn off Anthropic Human Review.

Rule out the simpler causes first. Check your requests against the limits on message reads and try again later. On Claude Platform, confirm that you send an access token for flagged messages, since a Developer API key returns 404.

If every read still fails, contact your Anthropic account team and ask about both possibilities: message reads not turned on, or the approval no longer in place.